**Q: I read about a "Let Claude try" button for CAPTCHAs, and that Claude can look up login codes for me. I'm on Claude Desktop on third-party (3P) and see neither. Is my install broken?**

A: Probably not, because both features behave differently in Claude Desktop on 3P. The **Let Claude try** option for CAPTCHAs isn't available there, so its absence is expected. Finding sign-in codes is possible on 3P, but Claude can do it only after your organization turns that capability on. If Claude isn't finding codes while it works with web pages in your tasks or Code sessions, ask whoever manages your Claude Desktop deployment whether the capability has been turned on.